**Q: Where should Managed Agents definitions live: in my Rust app or somewhere else?**

Our team is debating whether agent and environment setup belongs in the service's code. Is there a recommended approach?

**A:** There is. For Claude Managed Agents (beta), the recommendation is to describe agents and environments in files that you keep under version control, and to sync those files with the CLI command `ant apply`.

Creating them from code is the fallback for when you have to. In the Anthropic Rust SDK that means `client.beta().environments().create(params)` and `client.beta().agents().create(params)`. Put those calls in a setup step and save the IDs they return. Agents are persistent, so the running service only needs the stored IDs to reference what setup created.